An online retailer already sends its other model traffic through its own cloud account. Diego, who leads cloud infrastructure, wants Claude Code tasks running on company servers to do the same, and he plans to drop Anthropic's address from the outbound allowlist afterwards.

The first half of the plan works. In a Claude Code self-hosted environment, a public beta for Team and Enterprise plans that is off by default, the runner that executes sessions can send model requests to your own account on Amazon Bedrock or Google Cloud's Agent Platform instead of the Anthropic API, which is the default.

The second half doesn't. Even with model requests going to Bedrock or Agent Platform, the conversation still travels to `api.anthropic.com` in the session's event stream. The runner also polls that host for work. Diego must keep `api.anthropic.com` reachable.